**`quote-build` on path A and `built_from_text` estimates**

`quote-build`, in the claude-for-manufacturing plugin, degrades when a geometry estimate has a `geometry_path` of `A` (text specs, no drawing) or an `origin` of `built_from_text`. The output is "A ROM, never a firm quote". A yes from the estimator at Gate 3 does not make it firm, and neither does an override. The internal sheet labels it ROM. The customer document calls it a budgetary estimate and says nothing about how it was estimated.